The `retry-after` header on a Claude API response holds a wait time in seconds. A request retried before that time has passed might fail. The header is not guaranteed on every 429 error, so retry code has to handle its absence. One case always lacks it: the 429 returned when an organization has reached its monthly spend cap never includes `retry-after`.